# Questions and Answers: Running a Busy Clinic with build-guide

These questions concern `/legal-clinic:build-guide`, the skill in the legal-clinic plugin of `anthropics/claude-for-legal` that lets a law school clinic's supervising attorney configure student-facing skills.

**Which pedagogy posture fits a high-volume clinic?**
A posture sets how work is split between skill and student. The skill describes "assist" as good for high-volume clinics or when deadlines are tight. In assist, the skill produces the work product, and students review it and learn by editing. It is described as the fastest posture and also the least pedagogical.

**Can students send letters to clients on their own?**
Routine letters have a configurable review gate. For appointment letters, document requests and brief status letters, the supervisor chooses between reviewing them and letting the student send them directly. Letters with substantive advice or bad news always go through the supervisor.

**Must the supervisor read every internal document?**
No. An internal memo can be supervisor-reviewed or kept by the student. An intake summary can be reviewed at case rounds, reviewed before the client sees it, or kept by the student. The research-start roadmap is something the student works from directly.

**Can skills from other plugins take on some of the work?**
The skill offers examples, each under supervision. In a transactional clinic, a student can run `commercial-legal:review` for NDA triage or vendor review, with the output flagged for supervisor review before it reaches the client. In an immigration clinic, `litigation-legal:chronology` builds a timeline from client documents, and that timeline is flagged for supervisor review before it feeds a filing.